**Building footnotes for a museum chatbot**

A front-end developer is designing footnotes under each answer that a museum's chatbot gives about its PDF exhibition catalogues. She needs to know what data she can show: the quote, the catalogue's name, the pages.

With citations enabled on a PDF document block, the Claude API returns citations of type `page_location`. Each one includes `cited_text`, the passage quoted from the PDF, and `document_title`, the title set on the document block in the request. The fields `start_page_number` and `end_page_number` give the page range. This example, from the Claude Cookbook's Citations notebook (Python, `claude-sonnet-5-5`), cites text on page 1:

```json
{
  "type": "page_location",
  "cited_text": "In 2023, Amazon\u2019s total revenue grew 12% year-over-year (\u201cYoY\u201d) from $514B to $575B. ",
  "document_title": "Amazon 2023 Shareholder Letter",
  "start_page_number": 1,
  "end_page_number": 2
}
```

Page numbers are the only location given for PDFs. Plain text documents instead produce `char_location` citations.